**Q: I'm new to MCP. I'd love for my server to show people something they can click on inside the chat instead of just text. Is there a feature for that?**

Yes, the official Model Context Protocol (MCP) extension for this is MCP Apps. It provides interactive HTML interfaces that are rendered inline in the conversation. The identifier doesn't contain the word "apps": it is `io.modelcontextprotocol/ui`.

MCP Apps is opt-in like every MCP extension, so a client uses it only when both your server and that client declare support in the `extensions` field of their capabilities. The community-maintained Extension Support Matrix shows which clients support MCP Apps, and some entries are marked partial. For the extension's specification, look in the `modelcontextprotocol/ext-apps` repository on GitHub.